Cache lifetime and minimum token count are two basic checks when troubleshooting prompt caching on Claude Platform, the feature that reuses stored prompt prefixes. The lifetime is 5 minutes by default, and calls must be made within it to hit the cache. The minimum is the smallest number of tokens that can be cached, and the figure to validate against is the one for the model and platform in use.